**I typed `/plugin install` with a plugin's name in Claude Code and got a details screen rather than an install. Did I do something wrong?**

That's how the bare name behaves. In an interactive terminal session, what `/plugin install` (alias `i`) does depends on the argument. With nothing after it, you land on the **Discover** tab of the plugin panel. With only a `name`, the plugin's details open in that tab. To install directly, qualify the name with its marketplace:

```text
/plugin install name@marketplace
```

On Claude Code v2.1.339 or later, that qualified form installs the plugin at user scope.